`inferenceIdpOidc` is one of Claude Code's authentication and provider settings. It has developers sign in to their organization's LLM gateway with their company accounts. The scope is managed only: the organization places it in the managed settings it deploys, and it does not work from the user file `~/.claude/settings.json`, the project file `.claude/settings.json`, or the local file `.claude/settings.local.json`.